`lacks privileges` and `could not be checked` are startup log messages on a self-hosted Claude Managed Agents server. Either one means that the database role the servers use needs privileges on the new risk detection tables, which can keep risk detection out of the console. On Kubernetes, put the role's name in `migrate.grantTo` in your values file, and apply the change. If you run `cma-server migrate` yourself, set `CMA_STORE__MIGRATE_GRANT_TO` to the servers' role, run the command as the role that owns the tables, and then restart the servers.